**Q: Claude Build Day was the online hackathon for Opus 4.7, wasn't it?**

No, those were two different events. Claude Build Day was a hackathon in San Francisco, hosted by Anthropic in the week before June 15, 2026, where builders got together to put their ideas to work using Claude Opus 4.8. The virtual event was the Built with Opus 4.7 Claude Code hackathon, whose winners included Medkit, Wrench Board and Maieutic. When Anthropic published its interviews with those Opus 4.7 winners on June 15, 2026, it said it was still waiting to see what the Claude Build Day participants had built.